**Two Claude Code skills with the same name**

A skill listed as `<dir>:<name>` in Claude Code is a nested skill whose name clashed with another skill's. The directory prefix keeps the two apart, so neither is lost. This naming arrived on June 15, 2026 in version 2.1.178, together with the loading rule behind it: working on files in a nested location brings in the skills from that location's `.claude/skills` directory.